**Persistent state and bundled negotiation in MCP's handshake**

When version and capability negotiations are packed into one opening phase, telling the other side about capabilities appears tied to a required connection lifecycle. The same opening phase also creates state that both client and server must carry into every later exchange. These two effects of the mandatory initialization handshake in the Model Context Protocol (MCP) are the complaints made by SEP-2575, "Make MCP Stateless", a proposal created 2025-06-18. It has since reached Final status. Its text does not track protocol changes made after finalization, which appear in the current specification and changelog.